**Okay, I've done the browser login with `ant`. Now what actually benefits from it? Do I still pass credentials around in my code?**

Mostly you don't. `ant auth login` stores a profile for the Claude API, and later `ant` commands and SDK calls pick it up automatically. In the Python SDK, for example, a bare `Anthropic()` client with no key argument works after login.

Claude Code and the Claude Agent SDK resolve profiles the same way, with one exception: when `CLAUDE_CONFIG_DIR` is set and that directory has a profile of its own, named `claude-code-` plus eight characters.

Scripts that read `ANTHROPIC_API_KEY` directly from the environment are the gap. They don't work from the login.